**Your own channel with Claude Tag**

A channel of your own is a Slack channel you create with just you and Claude in it. Claude Tag, Claude's presence in Slack, treats it like any team channel: it runs on the channel's connections as set by an admin, keeps channel memory that you build, and bills the organization. You see the work, along with anyone you invite. This setup fits your own questions, digests and follow-ups, and it leaves them where a teammate can pick them up.